# Troubleshooting: Claude can't use a newly added credential in Claude Tag

**Symptom.** A credential for a tool was supplied for Claude Tag, yet Claude cannot act in that tool from a Slack channel. In Claude Tag, a connector holds Claude's own credential for a service, and admins manage it.

**Possible cause 1: the credential shows Not enabled.**
On the connector's page, look at the credential's status. **Not enabled** tells you that Claude Tag has stored the credential while no allow rule sends it anywhere yet. Claude has no use of it in that state.
*Fix:* click **Enable** beside the credential, then confirm, so that Claude can reach its hosts with the credential.

**Possible cause 2: the credential is waiting for approval.**
When a teammate submits a credential through a setup link, it is held with the status **Approval needed**. It stays that way until an admin has reviewed and approved it.
*Fix:* in admin settings, go to **Notifications** or **Home**, open the **Requests** tab (`https://claude.ai/admin-settings/notifications?tab=requests`), review the submission, and approve it.

**Is the thread's age the problem?**
For a connector that authenticates with a key or token, it isn't. That kind of connector works even in a thread that began before the connector was added, so check the two statuses above instead of restarting the conversation. New threads pick up new connectors without any extra step.

**Don't confuse this with plugins.** Adding or removing a plugin or skill affects new threads only, and a running thread keeps the set it began with. If the missing piece is a plugin's instructions and not the credential, start a fresh thread.